**Q: Two grey boxes on our Claude for Manufacturing floor map, one saying "no data" and one saying "OEE N/A". What's the difference?**

Both are neutral grey in the `daily-production-report` schematic, but the causes differ.

"No data" follows the skill's "absent is not zero" rule. The machine is confirmed on the layout but has no output or downtime row. It is excluded from every average, named in the list under the schematic and never shown as 0% OEE (overall equipment effectiveness).

"OEE N/A" means the machine has a row but OEE cannot be computed, because it has output with no scrap or no ideal cycle time recorded. Availability is still shown for that machine, and the reason is listed under the schematic.